Entity-level controls are one of the common control types described in the `audit-support` skill of Anthropic's finance plugin, which is published in the `anthropics/knowledge-work-plugins` GitHub repository. The skill defines them as broad controls that operate at the organizational level and affect multiple processes. It lists them alongside IT general controls, manual controls, automated controls and IT-dependent manual controls. The skill supports compliance with SOX Section 404, which requires management to assess the effectiveness of internal controls over financial reporting.